The Light connector, listed in the Claude marketplace, gives Claude a way to work with a user's data in Light, a finance platform for company spend, bills, cards and accounting. Claude acts on the user's behalf when it uses the connector. According to the listing, that access is scoped in two ways: to the user's own account and to the permissions the user holds.